A golf course posts a short conditions bulletin each morning. Devon's C# console app already asks Claude (`Model.ClaudeOpus5_6`) to write it and receives a response object, yet he hasn't found where the sentences for the notice board are kept.

With the Anthropic C# SDK, the reply from `client.Messages.Create` exposes `message.Content`, a collection of content blocks. The method for reaching a block's words is `TryPickText`. Used as an `if` condition, it passes for a text block and supplies that block through an `out` variable, whose `Text` property holds the string. The Claude API quickstart applies it to every block in turn:

```csharp
foreach (var block in message.Content)
{
    if (block.TryPickText(out var textBlock))
    {
        Console.WriteLine(textBlock.Text);
    }
}
```

Devon adds this loop below his request, and the console shows the bulletin as plain text.